The Claude GitHub App affects account linking when you connect GitHub in the browser for Claude Code cloud sessions. If GitHub accounts that you own have the app installed, Claude can link those accounts to your Claude organization during the connection. On Team and Enterprise plans, Owners of that Claude organization can see the linked accounts, and your personal GitHub account is included in what they can see.